**Did unified Claude switch itself on for us?**

*"Nobody here touched the setting. What happened to existing Team orgs by default?"*

Chat and Cowork unified is on by default for new Claude Team organizations. On December 1, 2026, it turned on by default for eligible existing ones, though not those with zero data retention. An owner's earlier choice stayed, whether on, off, or "Keep disabled."

If **Cloud code execution and file creation** was off, nothing turned on that day. Be aware, though: before your organization's deprecation date, when the separate chat and Cowork experience ends, switching that setting on turns on the unified experience immediately, unless an owner has turned Chat and Cowork unified off. You can turn it off in Organization settings > Capabilities.